**Q: The engine doesn't list a workflow's agents by name, so I figure the code-modernization pane's agent count leaves them out. Is that so?**

A: No, they are included. The fleet view in the code-modernization plugin's live pane for Claude Code counts every agent loop that makes a tool call. That covers a workflow's agents, even though the engine does not list them by name. The condition for being counted is making a tool call. From those counts the pane shows how many agents are active and how many are done, along with what the most recent ones are doing. Some of the plugin's steps start many agents at once, and the fleet view is the part of the pane that follows them.